An engineering manager at a logistics firm oversees several internal tools, some on recent Claude models and some on older ones. Hearing that the delivery of the model's summarized reasoning had changed, he asked which tools his team had to review and which could be left alone.

Anthropic's changelog entry from Dec 21, 2026 names exactly two models: Claude Opus 5.6 and Claude Sonnet 5.6. On those, thinking summaries (summaries of Claude's thinking) stopped streaming, and each one now arrives whole when its thinking block finishes. For everything before them, the entry states, "Earlier models don't change." The manager can sort his tools by the model each one calls. Those using Claude Opus 5.6 or Claude Sonnet 5.6 are affected, and those on earlier Claude models are not touched by this change.